A mobile game studio wants an agent to rebalance three hundred levels. The lead developer assumes the job must be chopped by hand into tiny unrelated requests, since no single conversation can hold it all.

Claude's latest models, such as Claude Opus 5.6, handle long-horizon reasoning tasks, meaning work that stretches over extended sessions, with strong state tracking. They stay oriented through incremental progress, advancing steadily on a few things at a time instead of attempting everything at once.

This strength shows especially across multiple context windows or task iterations. Claude Opus 5.6 can rebalance a group of levels, save its state, and resume in a fresh context window. The studio can treat the job as one continuing task: the agent records finished levels in a file such as `progress.txt`, and each new window starts with an instruction to review that file.